Forrester's analysis for Qonto's customers found that financial admin cost them up to 8 hours each month. Anthropic's case study on Qonto describes the work before Qonto launched its AI agents. An owner running payroll ended the month with 15 or 20 pay slips and made one manual transfer per slip. Client lists lived in a CRM or spreadsheet, and every invoice was re-keyed into Qonto one at a time. Cash flow was kept in hand-built spreadsheets, while account data went unused for decisions.